`bedrock-runtime` is the Amazon Bedrock endpoint that serves Claude Opus 4.5. It covers the InvokeModel and Converse APIs and uses Bedrock-style model IDs, which differ from Claude API IDs. For Claude Opus 4.5 the Bedrock ID is:

```
global.anthropic.claude-opus-4-5-20251101-v1:0
```

The string begins with `global.anthropic.` and ends with `-v1:0`. Claude Opus 4.5 has Deprecated status, and Claude Opus 5.6 is its recommended replacement.